**Someone clicked Continue with Claude and their email already has an account with us**

*While adding our connector, a user signed in with Claude, and the email matches an existing account. I assumed a match means I can always link the two right away. Correct?*

No. With sign-up from a connector (signing in with Claude is in beta), a matching address can require the person to log in to that existing account first. When it does, hold on to the authorization request that Claude sent your server and prompt for a new login. If the person logs in to the matching account, link it and move on to your permission screen, the page where they allow Claude access. Should they log in to a different account, don't link that one.